**Textbook Passage: How Limited Networking Shapes an Agent's Tools**

In Claude Managed Agents, an agent and the place where its tools execute are separate objects, and the Anthropic Terraform provider (beta) gives each its own resource type. `anthropic_beta_environment` describes the place: an isolated cloud container. `anthropic_beta_agent` describes the agent: a model, a system prompt and tools bundled together. Both need an organization with access to Claude Managed Agents.

```hcl
resource "anthropic_beta_environment" "sandbox" {
  name        = "build-box"
  description = "Container for a coding helper."

  config = {
    cloud = {
      networking = {
        limited = {
          allow_package_managers = true
        }
      }
    }
  }
}

resource "anthropic_beta_agent" "assistant" {
  name        = "coding-helper"
  description = "Helps with small coding tasks."

  model = {
    id = "claude-opus-5-6"
  }

  system = "You write short, tested scripts."

  tools = [
    {
      agent_toolset_20260401 = {
        configs = [
          { web_search = { enabled = false } },
          { web_fetch = { enabled = false } },
        ]
      }
    },
  ]
}

output "agent_id" {
  value = anthropic_beta_agent.assistant.id
}

output "environment_id" {
  value = anthropic_beta_environment.sandbox.id
}
```

The `limited` block with `allow_package_managers = true` lets the container reach package registries and code hosts, and nothing else. That restriction extends to the web search and web fetch tools. Because this environment lists no `allowed_hosts`, those two tools would come back with no search results and no pages, so the agent disables both inside `agent_toolset_20260401`.

Editing the agent, for example rewording `system`, publishes a new server-side version each time. The resource exports a `version` attribute that can be used for pinning.

A Managed Agents session brings the two objects together and needs the ID of each. The two `output` blocks expose those IDs from the configuration.